**Q: What should I tell Claude Code to do when it can't follow the plan exactly?**

A: One answer is the implementation notes prompt that Anthropic's Thariq Shihipar shares in "A field guide to Claude Fable 5: Finding your unknowns", dated July 6, 2026:

"Keep an implementation-notes.md file. If you hit an edge case that forces you to deviate from the plan, pick the conservative option, log it under 'Deviations', and keep going."

Claude is told to maintain the `implementation-notes.md` file while it works. For the case where an edge case forces a departure from the plan, the prompt gives three instructions: choose the conservative option, record the choice under the "Deviations" heading, and continue with the task.